# Comparison: Agent Identity Verification at Three Tiers

Anthropic's guide "Zero Trust for AI Agents" ranks identity and authentication as the foundation of all other security capabilities. An organization that cannot verify which agent is acting has no means of enforcing access controls, keeping audit trails or attributing actions. Without distinct identities, agents sit in an attribution gap, and Least Agency (giving each agent only the access its function needs) cannot be enforced. The guide sets a different identity requirement for each of its three capability tiers.

| Tier | Capability | What identity rests on |
|---|---|---|
| Foundation | Unique cryptographic identifiers for each agent instance | Persistent IDs backed by cryptographic material |
| Enterprise | Certificate-based authentication with full lifecycle management | X.509 certificates |
| Advanced | Hardware-backed identity with attestation | HSMs or TPMs |

**Foundation.** Each agent instance gets a persistent ID that is more than a label. The agent's lifecycle is tracked from creation through retirement, and its ID shows up in all logs and access requests.

**Enterprise.** Every agent is issued an X.509 certificate and must present it for all service connections. The organization manages the certificate lifecycle, including rotation and revocation.

**Advanced.** Agent credentials are stored in hardware security modules (HSMs) or trusted platform modules (TPMs). Remote attestation verifies an agent's integrity before access is granted, and sensitive operations use confidential computing enclaves.

Read from top to bottom, the tiers move from a cryptographically backed identifier, to a managed certificate required on every service connection, to credentials held in hardware with an integrity check ahead of access.